Onboarding and investigating payments in natural language are the two uses that one Claude marketplace listing names for its integration. For those uses, the listing says, the integration gives "direct access to the documentation, guidance, and operational tools" involved. The claim appears on the Checkout.com plugin page on claude.com, and the integration it describes is called the Checkout.com MCP.